**The `mcp__webhook__reply` permission prompt**

`mcp__webhook__reply` is the tool that triggers the permission dialog when testing the sample Claude Code channel `webhook.ts` in manual mode. The test message asks Claude to list files, and because listing is read-only it runs with no approval. The dialog opens only when Claude calls `reply` to send its answer. It shows first in the local Claude Code terminal, and a moment later the same prompt, with its five-letter ID, arrives in the `/events` stream. Channels, MCP servers that push events into a session, are in research preview and must be enabled for Team and Enterprise.